**Q: If the fine-grained-tool-streaming beta is active, can I still switch input streaming off for one specific tool? I believe there's a per-tool override.**

You're right. On a custom tool in the Claude beta Messages API, `eager_input_streaming` has three states:

- `true`: the tool's input parameters stream incrementally as they are generated, and types are inferred on the fly instead of the full JSON output being buffered.
- `false`: streaming is disabled for this tool, even when the fine-grained-tool-streaming beta is active.
- `null` (the default): the tool follows the default behavior based on the beta headers.

For your case, set `"eager_input_streaming": false` on the tool in question and leave the field unset on the others.